**Size limits and modalities of Claude Haiku 5.5**

For Claude Haiku 5.5, three specifications define what goes in and what comes out. The context window holds 1M tokens. A response on the synchronous Messages API can run to a maximum of 128K tokens. Accepted inputs are text and images, and the output is text. The 128K figure is specific to synchronous requests; the Message Batches API has a higher limit of 300K output tokens, which is in beta and needs the `output-300k-2026-03-24` header.